**The `/speed-to-lead` command**

`/speed-to-lead` is one of the commands for growing the business in the Claude for Small Business plugin.

```
/speed-to-lead
```

It answers new inquiries that come in on nights and weekends, offers real meeting times in its replies, and logs the inquiries to the owner's CRM (customer relationship management system). Like every workflow in the plugin, it starts in approval mode, where nothing sends until the owner says so.